Seeing a linked third-party app end the month slightly over its cap is expected behavior. Calls in progress are allowed to complete, and the request that pushes usage past the cap is served too. The counted figure also may not match the invoice; it tallies tokens and web searches at list price. Both behaviors belong to the monthly spend limit that a Claude Console organization sets for an app under linked billing, which is in beta.